`thinking-display-titles-2026-12-01` is the beta header that enables thinking titles, the short status lines that the Claude Messages API streams to say what Claude is working on while it thinks. The header must accompany each request that uses the feature. When it is missing, a request with `display: "titles"` in its `thinking` field fails with a 400 error. The feature is in beta and is eligible for zero data retention, with restrictions that apply to Covered Models.